`memory_store` resources can be attached to a Claude Managed Agents (beta) scheduled deployment that targets a self-hosted environment, on the condition that an SDK worker is used. The other two resource types are more restricted: `file` and `github_repository` need a cloud environment. A self-hosted deployment therefore supports memory stores but neither file resources nor GitHub repository resources.